**Does Claude Platform on AWS trace Managed Agents sessions?**

*I've run OpenTelemetry in production for years. We use Claude Platform on AWS and are adding Managed Agents next to our existing Messages API calls. Will both workloads be traceable, and is there a model restriction?*

Both workloads are covered. Claude Platform on AWS offers OpenTelemetry tracing for the Messages API and for Managed Agents, with all models supported for each, which matches the coverage on the Claude API. The spans take their attributes from the GenAI semantic conventions, so an observability platform that supports those conventions can recognize them without extra setup. This answer applies to Claude Platform on AWS specifically. Amazon Bedrock is a separate offering, and it lists tracing for the Messages API alone.